`customID` and `custom_id` are both valid spellings of the identifier key in a Message Batch request entry when using the Claude API PHP SDK. The key labels one request among those passed to `$client->messages->batches->create()`. Each entry below uses one of the accepted forms. On a result entry, the property is named `customID`.

```php
['customID' => 'req-1', 'params' => [...]]
['custom_id' => 'req-2', 'params' => [...]]
```